Camille builds a dialogue generator for a game studio. Over time she adjusted the sampling settings in her requests to shape how the characters' lines came out. When she moves the generator from Claude Sonnet 4.6 to the newer Sonnet, the calls come back as errors.

In Claude Sonnet 5, non-default values for three parameters return a 400 error:

```
temperature
top_p
top_k
```

The condition is the value. Anthropic's migration note says that non-default values of `temperature`, `top_p`, or `top_k` trigger the error, and the "or" means that one altered parameter is enough. Camille needs to check all three in her code and get rid of her custom values, so that none of them differs from its default when she calls `claude-sonnet-5`.